**I bookmarked the self-hosted sandbox examples for Claude Managed Agents in the cookbooks repo a while ago, and now there's only a note saying they moved. Where did they go, and why?**

They now live in the anthropics/claude-quickstarts repository, under `managed-agents/self-hosted-sandboxes`. Their old home was `managed_agents/self_hosted_sandboxes` in anthropics/claude-cookbooks. Note the spelling: the new path uses hyphens where the old one used underscores.

The reason is the kind of code they are. These examples are runnable apps rather than notebooks, and runnable apps belong in claude-quickstarts. The claude-cookbooks repository keeps the notebook demos for Claude Managed Agents, which is Anthropic's hosted runtime for stateful, tool-using agents. The new location is https://github.com/anthropics/claude-quickstarts/tree/main/managed-agents/self-hosted-sandboxes.